**Q: We have a service-account credential for a third-party API with no MCP server, and I'd rather not put it in a vault. Is the Managed Agents agent simply locked out of that API?**

No. Let the agent request the call while your code performs it. Declare a custom tool on the Claude Managed Agents agent, with no credentials in the definition. When the agent emits an allowed `agent.custom_tool_use` event, your orchestrator (the process reading the session's SSE stream) makes the authenticated call with the credential it holds and replies with `user.custom_tool_result`. The container never sees the secret.

This works for API keys, tokens and service-account credentials, and for CLIs as well as APIs. If you're in a cloud environment and open to a vault after all, an `environment_variable` credential is the first-class option.